Comparing the per-platform model lists for keep-tail compaction turns up one model with a single home. Other Mythos models show up in several places: Claude Mythos 5.1, for example, is supported on Amazon Bedrock, on Claude Models on Google Cloud (Google managed) and on Microsoft Foundry (hosted on Anthropic). The exception is Claude Mythos Preview, which only the Claude API lists for this Messages API beta, in which older turns become a summary and recent turns are resent verbatim.